**An SDK application reports that Claude Code is too old**

An application that starts returning 400 errors with code `claude_code_version_too_old` may be sending its requests through a bundled Claude Code binary that falls below a model's or an organization's minimum version. That binary comes with the package, so a newer one arrives through a package upgrade followed by an application restart. Where the application was compiled into a single-file executable, rebuilding it is required. These steps apply, except in a self-hosted environment, to the Claude Code binary bundled in an Agent SDK package.